Immigration status, financial account numbers, criminal history, and government ID numbers are among the information Claude never stores in memory. Health information and other sensitive topics are left out by default, though a user can opt in at Settings > Your Claude, or Settings > Memory in the older layout, with the option "Include sensitive topics in memory". Anything remembered stays open to viewing, editing, and deletion whenever the user wants. These rules govern Claude's memory, which Claude Cowork in the cloud shares with chat.